Nine possible tweaks fill a ticket for an event-ticketing company's Claude API integration, and an engineer intends to test every one. Several would trim perhaps one percent of the bill, and each test means paid model calls plus hours of her time.

A Claude API cost review is meant to say where the list stops. Each lever has a savings ceiling, the upper bound on what it could save. A lever does not earn an eval cycle when its ceiling is a small fraction of the bill, or when it would not repay the runs and effort needed to validate it. Every validation pass spends real API money and needs explicit approval with its expected cost. Most levers earn no place on any given workload, so she keeps the few with substantial ceilings, shows the profile evidence behind each number, and marks the cutoff.